`computer_20251124` is an earlier version of the computer use tool. On Amazon Bedrock, Claude Opus 5.5 and Claude Sonnet 5.5 accept it, but Claude Opus 5.6 rejects it with a 400 error. Migrating takes three steps: declare `computer_toolset_20260801` in the request's tools, drop the beta header that belonged to the earlier version, and update the agent loop, which is the code that carries out Claude's actions and returns the results. In Python, the replacement entry looks like this:

```python
tools=[{"type": "computer_toolset_20260801"}]
```